Owner access (beta), the Claude Enterprise permission that gives a custom role all of an Owner's admin permissions, applies only to users whose role is set to "Custom" and who belong to a group assigned to that role. Changing an Owner to "Custom" removes their built-in Owner access, so put them in the group first and change their role afterward. When roles come from directory sync with group mappings, map the user's identity provider group to "Custom" rather than Owner.